A health technology reporter wants to know why a records company would replace the model behind a summary tool that was already helping doctors. Elation Health's Clinical Insights, a feature for searching and summarizing chart data in its primary care electronic health record, first launched in September 2025 with another model provider. Anthropic's customer story names three challenges that limited it. Speed came first: the median time to first results was 26 seconds, too slow for tightly scheduled primary care visits. Trust was second, since clinicians needed clear citations back to source chart data to verify every statement at a glance. The third was fit for regulated healthcare workflows, where models must operate within HIPAA-compliant environments and strict governance frameworks. Elation migrated the feature, and Claude Haiku 4.5 now powers it exclusively.